**Q: Our developers want Claude to click around their screens and drive a browser. I assumed Claude Desktop on Claude for Government had all of that. Does it?**

No. Computer use, the capability where Claude sees the screen and controls the mouse and keyboard, isn't available in Claude Desktop on Claude for Government. The built-in browser is also unavailable, and so is Claude in Chrome. Your developers do keep one related ability: in Code, the desktop mode for software development, Claude can still preview an app from a local development server. A developer who mainly wants Claude to preview the app running on a local dev server can do that in Code, without screen control or the built-in browser.